`--listen <host:port>` makes `srt-proxy`, the standalone proxy in Anthropic's Sandbox Runtime (srt), bind its own address in place of `--listen-fd`, for development and tests. It accepts loopback: `127.0.0.0/8`, `[::1]` or `localhost`. Other addresses, an empty host (`:PORT`) included, are refused at start-up unless `--listen-any-interface` is also given. The listener has no authentication, so with that flag anything that can reach the port can use the proxy, and stderr carries a warning. `--listen-any-interface` does not affect `--listen-fd`, because the host owns that socket.

```sh
srt-proxy --listen <host:port> --decider-fd 5
```